A developer maintaining a warehouse inventory assistant on `claude-sonnet-5-6` got stuck chats moving again after the Claude API's 400 error about a thinking block "bound to a different conversation." Now she wants to know which reasoning was discarded, and she is about to write code that guesses by comparing histories.

The response already reports it. Her requests use this preserved thinking setting with the beta header `anthropic-beta: thinking-binding-controls-2026-08-01`:

```json
{
  "thinking": {
    "type": "adaptive",
    "block_binding": {
      "prefix_mismatch_behavior": "drop_block"
    }
  }
}
```

Under `"drop_block"`, the API drops the invalid thinking blocks, such as those whose earlier content changed after Claude produced them, and the request succeeds. The response's `input_transformations` array lists each block that the API dropped. She can log that array for every inventory chat and skip the guessing code.